**What `allowedMcpServers` doesn't cover**

`allowedMcpServers` is the Claude Code setting that restricts which MCP servers may load, but it has gaps an administrator should know about. Some servers skip the allowlist check entirely, for example every entry in the `managedMcpServers` managed setting. The allowlist doesn't filter claude.ai connectors in the desktop app's local and SSH sessions. In cloud sessions, a connector can be reached at a different URL, one that a `serverUrl` entry in the list doesn't match.